**Pull request description: one image for staging and production Claude traffic**

*Summary.* This change updates the deployment manifests for the summarizer service, which calls the Claude API with the Anthropic Python SDK and authenticates through Workload Identity Federation (WIF). WIF exchanges a JWT from our identity provider for a short-lived Anthropic access token.

*What changes.* The service builds its client as `Anthropic()`, with no arguments. In that form the SDK resolves credentials from environment variables or the active profile, and it is the pattern recommended over explicit credentials for production workloads. Both environments run the same container image, and each manifest injects its own values for:

- `ANTHROPIC_IDENTITY_TOKEN_FILE`
- `ANTHROPIC_ORGANIZATION_ID`
- `ANTHROPIC_WORKSPACE_ID`
- `ANTHROPIC_SERVICE_ACCOUNT_ID`
- `ANTHROPIC_FEDERATION_RULE_ID`

*Rule settings to review.* A federation rule maps matching JWTs to a service account and sets the minted token's scope and lifetime. Both of our rules came from the Claude Console's **Connect workload** wizard, and we kept its prefilled values, `oauth_scope=workspace:developer` and `token_lifetime_seconds=600`. Reviewers expecting 3,600 seconds are thinking of the API default, which applies when a request omits `token_lifetime_seconds`. Either prefilled value can be adjusted in the wizard if a workload needs another scope or lifetime; comment if you think this one does.

*Out of scope.* The translation service gets none of these variables. It uses Claude Models on Google Cloud (Anthropic managed), and a workload that calls Claude through a cloud platform's own endpoint authenticates with that platform's credentials, Google Cloud credentials in this case. WIF setup is for direct calls to the Claude API.